Before publishing a Claude Code plugin for other people to install, Arjun rereads his hook script. It uses values from its input inside shell commands, and he worries that a crafted value could make it run something he never intended.

That risk is an injection vulnerability, and the README for the hook-development scripts in the plugin-dev toolkit (anthropics/claude-plugins-official) gives four measures against it. Variables should always be quoted, written as `"$variable"`. The script should use `set -euo pipefail`. All input fields should be validated. And the linter should be run to catch issues:

```bash
./hook-linter.sh my-plugin/scripts/my-hook.sh
```

`hook-linter.sh` suits this last step because its checks include variable quoting for injection prevention, `set -euo pipefail` usage and input validation, which match the other three measures.